At the end of a long setup conversation, a real estate agent wants to know whether it finished and how much Claude actually captured. The last step of the `start` skill in Anthropic's productivity plugin has Claude report the results in this format, where each X stands for a count:

```
Productivity system ready:
- Tasks: TASKS.md (X items)
- Memory: X people, X terms, X projects
- Dashboard: open in browser

Use /productivity:update to keep things current (add --comprehensive for a deep scan).
```

The report gives the number of items in `TASKS.md`, the task list, followed by three memory counts: people, terms and projects. It also says that the dashboard, the file `dashboard.html`, can be opened in the browser. The agent can compare those counts with what he expected to see stored.